Halfway through registering for a note-taking tool from inside Claude, a graduate student on the Pro plan closes the tab to take a call. She wonders whether she has lost the chance to use her Claude account for it.

She hasn't. The tool's connector offers Claude as a sign-in option, which is in beta. On Free, Pro, Max, and Ultra plans, Claude's "How do you want to sign in?" dialog box appears when the person adds the connector, and it appears again when they retry an unfinished first sign-in. When the student retries, she can select "Continue with Claude" once more.

She needs to do this on claude.ai, which includes a phone's browser, or in Claude Desktop. The Claude mobile apps don't show the dialog box on any plan.